**What do attendees actually build in the Code with Claude San Francisco session on eval-driven agent development?**

Anthropic's listing for that Code with Claude session describes a 45-minute exercise built around slide decks. Attendees wire up a Managed Agent that generates decks, and they score it against SlidesBench. The last step is to iterate the agent's prompt based on what fails, so the failures found in scoring decide what gets changed. The listing puts it this way: "In 45 minutes you'll wire up a Managed Agent that generates decks, score it against SlidesBench, and iterate the prompt based on what fails."